**User-facing updates on Claude Fable 5.1**

User-facing updates are the text that a model writes for the user while working through tool calls. By default, Claude Fable 5.1 writes fewer of them during long tool-calling turns than Claude Fable 5 does. The difference grows more pronounced at higher effort and in longer tool chains. As a result, users may watch the agent go quiet for minutes at a time, or receive a final message that covers only the last step of the task.